Tomasz is a logistics consultant who belongs to three client organizations in Pipe17. He would like to use Claude across all of them and asks two things: does he need a separate login for each client, and how much will Claude be able to view?

With the Pipe17 connector from the Claude marketplace, a user signs in with their Pipe17 account, and that account reaches every organization they belong to. Tomasz signs in once and his three client organizations are within reach. Claude then acts as his Pipe17 user and sees only what he can see. If his user has no view of certain records in one organization, Claude has no view of them either, since it works under his Pipe17 identity.